Between a lecture and his café shift, Kofi has a short break and a nagging sense that he should think about life after his biology degree. His usual method, skimming job boards at random, leaves him with nothing to keep.

The career exploration and self-discovery exercise in Claude Academy's "AI in career planning" lesson (AI Fluency for Students course) gives that time a structure. It takes place in a conversation with Claude or an AI of the student's choice and has four stages:

1. Set up the conversation.
2. Gather information with the AI.
3. Reflect on yourself with AI guidance.
4. Create a career map, a saved summary of potential paths, roles of interest and skill gaps.

The estimated time is 15 minutes. That timing is only a guideline, so Kofi need not rush if the reflection stage runs longer than his break.